**`connected` in the runner's `/healthz` body**

`connected` is a field in the JSON body that a Claude Code self-hosted runner returns from `GET /healthz`, and it requires Claude Code v2.1.347 or later. The runner is the process that executes cloud sessions on your hosts in a self-hosted environment, in public beta on Team and Enterprise plans. One failed poll sets `connected` to `false`, and the next successful poll sets it to `true`. Don't restart a runner on a single `false`.